# The Shape of a Column: How Language Scores Spread Within One Claude Model

Anthropic measures Claude's cross-lingual performance on Global-MMLU, a 42-language extension of the MMLU (Massive Multitask Language Understanding) test set. The runs are zero-shot, meaning no solved examples are supplied, and they use adaptive thinking with the effort level at `max`. Questions that safety classifiers blocked or that received no answer are dropped, which removes at most 1.7 percent of the questions from any one score.

Each model has its own column, and each entry is a percentage of that model's own English score. A column therefore shows how evenly one model performs across languages. It cannot rank one model against another, and gaps under about 1 percentage point are measurement noise.

**A flat column.** Claude Fable 5.2 stays at 99.2% or higher in every listed language but Yoruba, where it reaches 98.5%.

**A flat column with a short tail.** Claude Opus 5.6 holds 99.0% or more throughout, apart from Bengali (98.8%), Swahili (98.4%) and Yoruba (97.2%).

**A column with a long tail.** Claude Haiku 5.5 covers a wider range:

| Share of Haiku 5.5's English score | Languages |
| --- | --- |
| 98.1% | Spanish, Portuguese (Brazil) |
| 97.7% | Italian, French, Chinese (Simplified) |
| 97.4% | German, Japanese |
| 97.1% | Indonesian |
| 97.0% | Korean |
| 96.6% | Arabic, Hindi |
| 95.4% | Bengali |
| 94.0% | Swahili |
| 87.0% | Yoruba |

Within the Haiku 5.5 column, the 0.4-point step from German to Korean is noise, while the 11.1 points between Spanish and Yoruba are far outside it. Placing Fable 5.2's Yoruba figure beside Opus 5.6's says nothing about which model answers more questions correctly, since each is measured against a different English baseline.